The Model Safety Disclosure Program and the Responsible Disclosure Policy are Anthropic's two public reporting paths, and each handles a different kind of problem. The first, hosted on HackerOne, receives model safety issues in Claude: jailbreaks, prompt injections, and harmful outputs. The second is the policy to follow when reporting a security vulnerability, and it contains a section called "How to Submit a Report."